Three requests reached the developer of a wedding-seating planner in one week. Support wanted the cause of a failed seating chart, the founder wanted numbers on response time and token spend, and a new hire wanted realistic test cases instead of invented guest lists.

One Claude Platform feature serves all three: OpenTelemetry (OTel) tracing. The Claude API and the Anthropic SDK can trace Messages API requests, tool uses, and Managed Agents sessions, where a trace is the full record of one request through a system. The traces help debug requests that fail or run slowly, track latency and token spend, and build evals from real traffic. The developer can register a tracer provider with the SDK, add an API tracing destination in the Claude Console or with the Admin API (Admin permission required), or do both.